**How to call a feature controller in a Zoom Meeting SDK Electron app**

This procedure follows the Meeting SDK Electron architecture guide in the partner-built Zoom plugin, which is part of Anthropic's knowledge-work-plugins repository on GitHub. In the Electron wrapper, feature controllers are the layer that covers individual meeting areas such as audio, video, participants, recording, share and chat. The guide gives one sequence, which it calls the universal pattern, for working with any service or controller.

**Step 1: Get the service or controller.** For a recording feature, that means the controller for recording. For a chat feature, it means the one for chat.

**Step 2: Register the event callback or callbacks.** A callback is the function that receives a result later. In the guide's order, registration comes before the action.

**Step 3: Invoke the async action.** The action is asynchronous, and its outcome is dealt with in the next step.

**Step 4: Handle the callback result or error codes.** The step covers failures as well as successful results.

An app that uses several controllers repeats these four steps for each of them, and the guide offers three recommendations for the implementation:

- Route callbacks centrally, through one internal event bus, meaning a single channel inside the app that carries the events.
- Give each module typed wrapper methods. The guide's stated reason is to reduce invocation mistakes.
- Log the SDK's return codes consistently, so that they serve for diagnostics.